Claude Sonnet 4.6 is the one Sonnet model whose interleaved thinking support splits the two Microsoft Foundry variants. Interleaved thinking is reasoning between tool calls, and in the Messages API it is Available for Claude Sonnet 4.6 on Microsoft Foundry (hosted on Anthropic) and Claude Models on Google Cloud (Google managed), but Microsoft Foundry (hosted on Azure) does not list that model. Claude Sonnet 5.6, Claude Sonnet 5.5 and Claude Sonnet 5 are Available on all three platforms.